`claude mcp add` registers an OAuth-protected Model Context Protocol (MCP) server with Claude Code in the same form used for any hosted server. Run it in your terminal, here with Sentry's URL:

```bash
claude mcp add --transport http sentry https://mcp.sentry.dev/mcp
```

After this command, `claude mcp list` shows the server with `! Needs authentication`. That status is expected, because the browser sign-in hasn't happened yet, and completing the sign-in is the next step.